An operations engineer tests an agent that tidies shared storage. Across hundreds of trials the headline score looks excellent, yet in two runs the agent deleted data it should have kept. He wonders whether the average is hiding what matters.

Anthropic's cwc-workshops repository addresses this in the audit checklist of the eval-audit-and-sweep skill, written for the "Picking the Right Model" workshop. The check concerns aggregation, meaning how per-item scores roll up into one headline number. Averaging is the right default when the question is typical-case quality. For rare or high-stakes behaviours, with safety violations, data deletion and irreversible actions as the checklist's examples, a fail-on-any-occurrence or worst-case aggregate often reflects what matters better, because many easy cases dilute a mean. The engineer can keep the average for ordinary tasks and report deletion separately, failing the run if it happens even once.